With JSON outputs on Claude Platform, the developer states the wanted structure in one of two forms: a JSON schema, or a type in the developer's programming language. That description is sent with the request. A supported model such as `claude-opus-5-6` returns JSON that follows the schema, and the JSON is found in the response's text content block. JSON outputs are part of structured outputs, and a response might miss the schema in rare cases.